Students in a university's applied AI course use a tutoring app built on Claude Fable 5.1. The teaching assistant who maintains it wants a reading for a seminar on how a lab decides to release a model, and so far he has only stitched together news summaries.

Anthropic's system card for Claude Fable 5.1 and Claude Mythos 5.1 fits this need. The card contains more than safety evaluations: it also documents the deployment decisions made for the two models. It is published at https://www.anthropic.com/claude-fable-5-1-mythos-5-1-system-card, and he can assign that address as the primary reading.

One card covers both models. Claude Mythos 5.1 is the same model as Claude Fable 5.1, offered only to organizations verified through Anthropic's verification programs, such as the Cyber Verification Program. An organization that wants Claude Mythos 5.1 applies to the program that covers its use case.